**Q: If my tool fails while the SDK's tool runner is calling it, I'd expect that to come back to my program as an SDK error. Is that what happens?**

A: That is not how the Claude SDKs are meant to treat it. Their shared rules, written in the CLAUDE.md of anthropics/anthropic-sdk-rust, state that a failure inside a tool isn't an SDK failure. The tool runner sends the failure to the model as an `is_error` tool result. The model therefore receives word of the failure through the tool result, marked as an error.